**Q: I've been reading the Zoom plugin's example router and I'm curious: besides auth, which skills get paired together in the chain?**

The `buildChain` function in the example `zoom-general` router (Zoom plugin, Anthropic's knowledge-work-plugins repository) builds the list of skills that accompany the primary one. Its pairing rules include these, where `s` holds the keyword signals:

```ts
if (primary === 'zoom-meeting-sdk-web-component-view') chain.add('zoom-meeting-sdk-web');
if (primary === 'contact-center' && s.virtualAgent) chain.add('virtual-agent');
if (primary === 'virtual-agent' && s.contactCenter) chain.add('contact-center');
if (s.webhooks || s.websockets) chain.add('zoom-rest-api');
if (s.mcp && s.restApi) {
  chain.add('zoom-rest-api');
  chain.add('zoom-mcp');
}
```

Webhooks or websockets add `zoom-rest-api` because event channels often pair with REST resource management. MCP and REST signals together add both `zoom-rest-api` and `zoom-mcp`. A Component View primary chains `zoom-meeting-sdk-web`. Contact center and virtual agent chain each other when one is primary and the other's signal is present.